**Two Enterprise Admin API keys write to our plugins, one for releases and one for access settings. Where can I see which key did what?**

Query your organization's Compliance API Activity Feed. It records writes made through the Plugins API, which is available to Claude Enterprise organizations only. Each recorded write is attributed to the key that sent it, shown as an `api_actor` carrying that key's `apikey_` ID, so your release key and your access key appear with different IDs.

One kind of write is missing on purpose. A request that changes no field or setting records nothing. If the access key sets an installation setting to the value it already has, no event appears, so the feed can't give you a count of every request a key sent.